A Go service turns marine weather bulletins into plain-language alerts for sailors. Some of its Claude API calls drop the key by deleting `X-Api-Key`, and others set that header to a marina partner's key. Neither trick works with the Go SDK for API version `2026-10-21`, which sends the key as `Authorization: Bearer <key>`.

To keep the key off a request, delete `Authorization`:

```go
// Before
client.Messages.New(ctx, params, option.WithHeaderDel("X-Api-Key"))

// After
client.Messages.New(ctx, params, option.WithHeaderDel("Authorization"))
```

For the partner's calls, `option.WithHeader("X-Api-Key", otherKey)` now leaves the client's key in place, and both keys go out. Passing `option.WithAPIKey(otherKey)` sends the other key with that one request.

If a deletion existed only so that an authentication token went out alone, remove that code entirely, because deleting `Authorization` would take the token away.